The agent whose output gets checked by another agent does not have to be an orchestrator, meaning a lead agent that delegates work. For that reason Anthropic moved to a broader name for what one of its earlier posts had called the "verification subagent" pattern. Its April 2026 article on coordination patterns, which ranks the design as the simplest multi-agent pattern and among the most deployed, calls it generator-verifier.